**Making sure a pass was earned**

A passing score says something about a Claude-powered app only if the model solved the task without seeing the solution. Asking the model in its prompt to leave the answer key alone cannot guarantee that, because the key is still there to be read. The dependable arrangement removes access altogether: rubrics, expected outputs and reference answers sit with the scoring code and nowhere in the model's context. This practice is called isolating ground truth, and it needs to be structural.